**Storing the second model's output after a takeover**

A refused turn has been handed to another model on the Claude API, and the reply has arrived. Where does it go in the conversation history? Its `content` is appended to the same `assistant` message as the blocks written before the refusal. The unfinished block from the refused response should come off the screen, because the model that took over never saw it. Under the Resumable Messages beta, such a takeover reply opens with a `fallback` block.